**How skills and MCP servers load in Claude Code**

Skills load in two stages in Claude Code. Their descriptions load at session start by default and carry a low cost on every request, while a skill's full content loads only when it is used. MCP servers follow a similar approach: tool names load at session start, and full schemas load on demand. An MCP server's context cost therefore stays low until one of its tools is used.